In the middle of a sales call, a rep needs to find a rival's weak point, a reply to an objection or a reframing of a claim quickly. Claude can organize that material under tabs for vulnerabilities, talk tracks, discovery questions, objections and positioning, where each objection is paired with a response and proof points. Beside the tabs, a sidebar can show win metrics and walk-away red flags such as no timeline, purely feature-driven decisions or zero dissatisfaction with the incumbent. This quick-reference layout is the battlecard that Claude produces.